A design engineer at a tooling shop likes to know what each piece of an add-on does before she installs it. Her drawings and models live in Autodesk Fusion, and she wants to see whether a manufacturing add-on for Claude comes with a link to it and how that link is labelled.

On the claude.com marketplace page for the Claude for Manufacturing plugin, the "What's included" list has an entry called Fusion, placed above the plugin's skills. The listing marks that entry with the note "Sends data to another service". So the plugin does include a Fusion connection, and by the listing's own label that connection passes data to another service.

Autodesk Fusion is also one of four systems the plugin works with once connected, alongside Microsoft 365, Oracle NetSuite and Infor M3.